**Q: If I run /briefing in Unpaid Intern, it tells me what's on my calendar and what I'm still waiting on from other people, right?**

Yes, both of those are part of it. In the Unpaid Intern plugin on the Claude marketplace, /briefing is the command that covers the day, and the listing names four things it includes: what needs you, the calendar, what you are waiting on, and prep for tomorrow. So besides the two items you mentioned, the /briefing command also raises whatever needs your attention and looks ahead with preparation for the next day.